**Timeline: A Phone Loses Signal During a Claude Managed Agents Reply**

The app in this timeline talks to a Claude Managed Agents (beta) session through a Python backend. It uses live previews: `event_start` and `event_delta` events that show text before the buffered `agent.message`, which is emitted when the model request finishes.

```python
stream = client.beta.sessions.events.stream(
    session_id=session.id,
    event_deltas=["agent.message"],
)
```

**Moment 1.** Deltas for reply A flow, then stop mid-sentence while the connection is still healthy. One explanation is load: the server may shed deltas, leaving an unbroken prefix and sending no more for that event. The app keeps the text marked as provisional, because only the buffered message, which will be complete, counts as final.

**Moment 2.** The stream connection drops. Deltas produced from here on are gone for good. They are delivered only to an open connection that opted in, nothing replays them on reconnect, and no call re-requests them. A thread stream would behave identically.

**Moment 3.** During the outage, reply A finishes and the model request for reply B starts.

**Moment 4.** The backend reconnects with the consolidation pattern: open the stream first, fetch history, then deduplicate by event ID.

```python
history = client.beta.sessions.events.list(
    session_id=session.id,
)
```

The history contains the buffered `agent.message` for reply A, which replaces the stale prefix. It holds no `event_start` or `event_delta`; those live only on the SSE stream and are stored neither in `GET /v1/sessions/{id}/events` nor in a thread's event history.

**Moment 5.** Reply B shows no incremental text, even though the new connection passed `event_deltas`. It opened after B's model request had begun, so it receives no deltas for that event, and B appears all at once when its buffered message arrives.